Engineering leaders who need day-by-day figures on how their teams use Claude Code can fetch them in code. Anthropic aggregates Claude Code usage and productivity metrics per day and exposes them to organizations for productivity analysis and custom dashboards. That interface is the Claude Code Analytics Admin API, which requires Admin API credentials and is reached on `https://api.anthropic.com` at the path `/v1/organizations/usage_report/claude_code`.